Still waiting for an API key, a contractor wants to check that his virtual desktop and the example driver talk to each other. The Computer Toolset Quickstart in Anthropic's anthropics/claude-quickstarts repository includes `exercise`, which needs neither a model nor a key:

```bash
python exercise.py        # Python
npm run exercise          # TypeScript
```

It connects the driver to the VNC server, sends the calls a model would send through the entry point the tool runner uses, and prints each `tool_result` as the model would see it, with screenshot bytes elided.

Six calls are answered: `screenshot`, a `left_click` at the screen's centre, `type`, `key`, `wait` and a second `screenshot`. Two are refused with `is_error`: a `left_click` one pixel off the screen, and `zoom`, which the driver leaves out. If any call comes back differently, the script exits non-zero.